# Worked example: tallying Binder Gauntlet descriptors by hand

Binder Gauntlet is Anthropic's guide and skill for designing and checking de novo miniprotein binders. This exercise applies some of the developability descriptors from its back-tests to a made-up ten-residue sequence, read from the N-terminus:

```
Q E E K N G S M D P
```

**Charge.** The charged residues are D, E, K and R. Four are present (E, E, K, D), so the charged fraction is 0.4, and E-E-K forms a run of three. The full charge group also covers isoelectric point, net charge at pH 7.4, extreme net charge over any 10-residue window, and the largest positive (K, R) and negative (D, E) surface regions.

**Chemical liabilities.** The counted motifs are Asn-Gly, Asn-Ser, Asp-Gly, Asp-Ser, Asp-Pro, N-X-S/T sequons and N-terminal Gln, plus their total. This sequence has an N-terminal Gln, one Asn-Gly, one sequon (N-G-S) and one Asp-Pro. Its cysteine count is zero, so no cysteine can be unpaired. With a structure, Asn-Gly, Asn-Ser, Asp-Gly and Asp-Ser sites, and Met and Trp residues, are further counted as exposed (relative accessibility ≥ 0.20 in the binder alone) or in the interface (at least 1 Å² lost when the partner is present).

**Size and other descriptors.** Length is 10 and lysine count is 1. Absorbance at 280 nm of a 1 mg/ml solution is derived from Trp and Tyr content; with neither present it is zero, which means not measurable. Molecular weight, binder-side buried interface surface, helix-favouring residue share and the instability index complete the list. The back-tests include that last index because people ask for it, and state that discrimination is not the reason.